Four kinds of evidence in user messages point to behaviors that a Claude Code user wants prevented: a direct request such as "don't do X", a correction or reversion of something Claude did, a frustrated reaction such as "I didn't ask for that", and the same problem arising multiple times. An agent launched through the Task tool, with `subagent_type` set to "general-purpose", is asked to look for all four. The hookify plugin's `/hookify` command supplies that agent's prompt.